**Q: I'm a bit lost. I launched `/claude-api migrate`, it detoured into building an eval, and now it's asking about committing files. Has my migration been dropped?**

No, the order is intended. Four claude-api skill workflows can lead into eval building: `/claude-api hillclimb`, `/claude-api cost-optimize`, `/claude-api latency-optimize` and `/claude-api migrate`. When one of them does, the eval's commit step is completed first, and work then resumes in the workflow you started from.

So answer the question in front of you. The choices are to commit the eval (recommended), commit the eval with its transcripts, or not commit. Once your choice is carried out, the migration picks up again. You won't be pointed onward to some other workflow, as you would be after starting with `/claude-api build-eval` directly.